When a homeowner's question about a deck renovation turns structurally tricky, an estimating app escalates the chat to Claude Fable 5.2. Its developer has been pasting a hand-made recap of the earlier model's analysis into a new message, unsure whether any reasoning survives the handoff.

Whether it survives depends on the starting model. Reasoning travels in thinking blocks, and a conversation that moves into Claude Fable 5.2 or Claude Mythos 5.2 from most models keeps it. Claude Fable 5.1 to Claude Fable 5.2 is one such switch. A move between Claude Fable 5.2 and Claude Mythos 5.2 keeps it too, in either direction.

Two starting models are exceptions: a switch from Claude Opus 5.6 or Claude Sonnet 5.6 drops the reasoning. In that case the Claude API removes the unreadable blocks, doesn't bill them, and completes the request. Either way, the app should send the whole conversation to the new model.